`"between_tools"` is a thinking type that belongs to one model on the Claude API: Claude Sonnet 5.5. It turns thinking off there, filling the role that `"disabled"` plays on models such as Claude Opus 5. The setting works only with effort at `high` or lower, and no other model accepts it.

```json
{
  "thinking": {"type": "between_tools"},
  "output_config": {"effort": "high"}
}
```